**Q: Which plans get `/auto-mode-setup` in Claude Code? A teammate told me it's subscription-only and won't work with my Console API key.**

Your teammate is mistaken. `/auto-mode-setup`, the Claude Code command that drafts `autoMode.environment` entries for the auto mode classifier, is available on Pro, Max, Ultra, Team, and Enterprise plans and also with a Claude Console API key. The minimum version is what differs:

| How you use Claude Code | Minimum version |
|---|---|
| Pro, Max, Ultra, or Team plan | v2.1.228 |
| Pro, Max, Ultra, or Team plan on native Windows | v2.1.233 |
| Enterprise plan | v2.1.283 |
| Claude Console API key | v2.1.283 |

With a Console API key, you need v2.1.283 or later. Run `claude --version` in your shell to see which version you have.